**Q: My daily-brief deployment posted nothing this morning and I got no error. Could the spending cap be involved, and how high is it?**

It could be. In the daily-brief Managed Agents quickstart (anthropics/claude-quickstarts), `agents/daily-brief/deployment.md` caps each run at $5.00. The value is a string in cents:

```yaml
amount: "500"
```

A run that reaches the budget pauses rather than fails, and from the Slack channel a paused run looks like silence. When a brief goes missing, check the deployment's runs in the Console. The quickstart's README suggests tightening the cap after a week of real runs.